Which hostnames are involved, which ports are used, and how is a forward proxy set up? A network administrator can have all three questions when a team plans to deploy an MCP tunnel in Claude Enterprise. Anthropic collects the answers under the reference topic Network requirements, which is separate from the Configuration topic on proxy settings and chart values for the tunnel stack.